Each morning a farm co-op's manager wants a page showing what the crop-report agent did the previous evening. Nobody was connected while it worked, and the developer has no wish to keep a live connection open just to collect a history.

Claude Managed Agents (beta) lets a client poll a session's events instead of streaming them. A GET request to `https://api.anthropic.com/v1/sessions/$SESSION_ID/events` retrieves them. The results are paginated, and the next page is requested with the `page` query parameter, whose value looks like `page_abc123`.

```bash
HEADERS=(
  -H "Content-Type: application/json"
  -H "x-api-key: $ANTHROPIC_API_KEY"
  -H "anthropic-version: 2026-10-21"
  -H "anthropic-beta: managed-agents-2026-04-01"
)

curl https://api.anthropic.com/v1/sessions/$SESSION_ID/events \
  "${HEADERS[@]}"

# Next page
curl "https://api.anthropic.com/v1/sessions/$SESSION_ID/events?page=page_abc123" \
  "${HEADERS[@]}"
```

The report code should account for further pages rather than assume that one response holds everything.